# Pre-upgrade audit for a Ruby project on the Claude API

Before moving a Ruby application and its `ant` CLI helper scripts to the releases for API version `2026-10-21`, search the repository for four things. Each one marks something these releases remove.

**`compaction_control:`** This tool runner option configured compaction, the summarizing of a conversation, on the client. It is gone. A project that has run on v1.74.0 has seen the warning sign already, since that version raised an `ArgumentError` when the option was passed. The substitute is server-side compaction under the `compact-2026-01-12` beta.

**`betas:` on `client.models`.** This finding is the easiest to miss at run time. `client.models.retrieve` and `client.models.list` raise nothing when given `betas:`, yet the `anthropic-beta` header is no longer set from it. Route the call through the beta client:

```ruby
# Header not sent
page = client.models.list(betas: [beta])

# Header sent
page = client.beta.models.list(betas: [beta])
```

The params classes `Anthropic::ModelRetrieveParams` and `Anthropic::ModelListParams` have no `betas` field either.

**`ant models` with `--beta`.** Scripts need the command group `ant beta:models`, because `ant models` no longer takes that flag:

```bash
ant beta:models list --beta "$BETA"
```

**Text Completions calls.** The Ruby SDK and the CLI both drop this legacy API, as do the TypeScript, Go, and Java SDKs. Port the calls to the Messages API, since newer models and features have no Text Completions support.